A tool that still runs under the HIPAA configuration is not necessarily covered by an organization's Business Associate Agreement (BAA) with Anthropic. Two Claude Code integrations keep functioning once the unified or earlier HIPAA configuration is applied, yet sit outside both the BAA and Claude Code (local mode), which covers terminal and Claude Desktop Code tab sessions. They are the Claude Code extension for VS Code and the Claude Code extension for JetBrains.